The owner of a small furniture-importing business needs an outside lawyer and has never hired a law firm before. She has to put into words what she needs, narrow a field of firms down to a few, and then weigh what each of those firms offers. She already works in Claude most days and would rather not move these steps somewhere else.

Lumnia, a plugin in the Claude marketplace, covers those three steps. Its listing says that users can "Draft legal requests, shortlist law firms and compare proposals in Claude." For the importer, that means writing the legal request in Claude, building the shortlist of law firms there, and comparing the firms' proposals in the same place. To get the plugin, she uses the "Add to Claude" link on Lumnia's marketplace page.